An audit timeline for a venture fund should show what Claude did during a conversation, not only what it said. The developer plans a join to stitch each claude.ai chat to the cloud session it continued in, but no join is needed.

The Compliance API for Claude Enterprise returns chats in the unified Claude experience like any other chat, so one that continues in a session in the cloud comes back as a single chat. Claude's work there appears in each message's `content`. A `tool_use` block gives the tool's `name` and `input`, and a `tool_result` block gives its output, matched by `tool_use_id`. The timeline pairs blocks on that field.

A `tool_result` block can also hold connector text kept in a file. Documented exceptions cover what chat messages do not return, so the timeline should not assume completeness.